**How a plugin gets a slash command name**

To offer `/run-tests` in Claude Code, a plugin author names the command's file `run-tests.md`, because the file name determines the slash command; `code-review.md` produces `/code-review` the same way. An agent file follows a similar lowercase, hyphenated style and describes the role, as in `test-generator.md` or `code-reviewer.md`. For a skill the style applies to a directory, for example `api-testing/` or `error-handling/`. The plugin-structure skill in Anthropic's plugin-dev plugin calls this convention kebab-case.